To restrict Claude's email classification to fixed values, a listener (event-driven TypeScript script) in the email-agent demo of Anthropic's claude-agent-sdk-demos repository lists them with `enum` in the JSON Schema it passes to `context.callAgent`. The allowed `category` values are urgent, newsletter, personal, work and spam. `priority` may be high, normal or low, and `suggestedAction` may be archive, star, label or none. A string `reasoning` is mandatory, while the string array `suggestedLabels` may be absent:

```typescript
required: ["category", "priority", "suggestedAction", "reasoning"]
```

This schema belongs to the `smart_classifier` example.